`<COMPARTMENT_UUID>` and `<WORKSPACE_ID>` are placeholders for two separate workspace identifiers in an AWS KMS key policy for a customer-managed encryption key (CMEK) on Claude Platform on AWS. The first takes the compartment ID and appears in the condition on `kms:EncryptionContext:anthropic:compartment_uuid`. The second takes the workspace ID, a value beginning with `wrkspc_`, and ends a full workspace ARN:

```text
arn:aws:aws-external-anthropic:<REGION>:<AWS_ACCOUNT_ID>:workspace/<WORKSPACE_ID>
```

Never put the compartment ID into that ARN.